Federation issuer, federation rule and service account endpoints in Anthropic's Admin API (organization management under `https://api.anthropic.com/v1/organizations/*`) accept one kind of credential: an OAuth token with the `org:admin` scope. Every API key is rejected there, including an Admin API key beginning `sk-ant-admin...`. The default SDK client and the `ant` CLI read the token from `ANTHROPIC_AUTH_TOKEN`, and a raw HTTP request carries it in the `authorization: Bearer` header. With the SDK or CLI, `ANTHROPIC_API_KEY` must stay unset in that shell, because an API key is used in preference to the token.